**Worked case: `docs.example.com` and a rejected session**

An environment with `limited` networking lists `["example.com"]` as its hosts, and the agent's enabled web tool names `docs.example.com` as a permitted domain. Creating this Claude Managed Agents session has failed with a 400 error since October 7, 2026, as has a session update that adds the same entry. The reason is that a host entry matches a single exact host unless it starts with `*.`. Two fixes exist: add `docs.example.com` to `allowed_hosts`, or remove it from the tool's `allowed_domains`.